A department head keeps reviewing science plans with two flaws: walls of text with nothing visual for students, and far more activity than one class period can hold. He checks whether Claude for Teachers has any rule about either.

It has two, in the science reference of the `k12-lesson-plan-creation` skill, published in Anthropic's anthropics/k12-teacher-skills repository. Both apply to all science lessons, whatever the grade band or curriculum. First, every lesson must include at least one visual scaffold, accompanied by a teacher-facing rationale that justifies the choice, so the visual comes with a written reason for the teacher. Second, Claude is told to make sure that the overall timing and the timing of each part of the lesson are realistic, with the instruction "do not overload the lesson."